Limits, retries and hedges are the Claude API latency levers for bounding the slowest tasks, the ones at the 99th percentile (p99) of task time. Other levers, including effort, model selection and turning thinking off, do a different job. They shorten the typical task and its p90, the time within which 90 percent of tasks finish, but none of them puts a bound on p99.